# Study Notes: Master and Admin Scopes in Zoom's Classic OAuth List

Several groups of Zoom's classic OAuth scopes (named permissions, each with associated APIs) contain both a scope ending in `:master` and scopes ending in `:admin`. In the cases below, the master scope's description refers to a sub account. The partner-built Zoom plugin for Claude, in anthropics/knowledge-work-plugins, lists the APIs for each, and the relation between the master and admin lists varies by group.

*Voice calls: identical lists.* The admin scope `contact_center_voice_call:read:admin` is described as "view voice call information" and has a single API, List voice call logs. The scope `contact_center_voice_call:master`, which views a sub account's voice call information, lists that same API.

*Dashboard: master has one fewer.* A sub account's Dashboard data is viewed with `dashboard:master`. In the plugin's reference, its APIs match those of `dashboard:read:admin` apart from List meetings, which only the admin scope shows. List webinars appears under both.

*H.323 devices: master combines two admin lists.* The scope `h323:read:admin` views all users' H.323 devices and offers List all H.323/SIP devices. The scope `h323:write:admin` views and manages all users' H.323 devices and offers Create a H.323/SIP device, Update a H.323/SIP device and Delete a H.323/SIP device, without the List API. For a sub account, `h323:master` views and manages H.323 devices with all four of those APIs under one scope.